**Advisor tool, tool search tool and threshold compaction**

The advisor tool (`advisor`), the tool search tool (`tool_search`) and threshold compaction (`context_management`) in the Claude Messages API are eligible for zero data retention (Legacy ZDR and the beta Enterprise Frontier Safeguards ZDR), but not for HIPAA readiness. Advisor model output comes back in the API response, with nothing stored server-side afterward. Tool search examines the request's tool definitions in memory per call and stores nothing after the response. Compaction results are round-tripped statelessly through the API response.